Persona, rules, canned replies and the employee's question all sit in one long string in a wind-energy company's internal chatbot. The developer wants a cleaner layout and needs to decide which pieces belong in Claude's system prompt and which in the user turn.

Anthropic's AcmeBot example of role prompting for an enterprise chatbot on Claude Platform offers a split to copy. Its system prompt, which defines Claude's role, holds three things: the persona (AcmeBot, assistant for AcmeTechCo), the duties, and the tone. Its user turn carries what concerns the request: the end user's query, the rules for interaction, and guidelines for specific situations.

```text
System: persona, duties, tone
User:   the query in <user_query> tags,
        rules for interaction,
        situation guidelines with sample replies
```

The developer sorts the long string accordingly, moving name, job and voice into the system prompt and everything else into the user turn.